Tiers 2 and 3 of the customer-research skill, in Anthropic's customer-support plugin, sit just below official internal sources in a five-tier search. Tier 2 is organizational context: CRM notes (account notes, activity history, previous answers, opportunity details), the support platform if connected (previous resolutions, known issues, workarounds) and meeting notes. Tier 3 is team communications: chat channels, email correspondence, and calendar notes such as meeting agendas and post-meeting notes.